Wen has a formatter plugin for Claude Code that she relies on and an experimental one that keeps getting in the way. She wants one on and the other off, recorded in a file she can read.

The `enabledPlugins` setting switches individual plugins on or off. It is an object whose keys take the form `plugin-name@marketplace-name` and whose values are Booleans:

```json
{
  "enabledPlugins": {
    "code-formatter@team-tools": true,
    "experimental-features@personal": false
  }
}
```

Here `code-formatter` from the `team-tools` marketplace is on, and `experimental-features` from `personal` is off. The key is unset by default. It can go in any of the four settings scopes: user (`~/.claude/settings.json`), project (`.claude/settings.json`), local (`.claude/settings.local.json`), or managed settings deployed by an organization.